**Prompt injection classifiers for the browser use tool**

Prompt injection classifiers are an extra layer of defense that Anthropic applies when an application uses Claude's browser use tool (`browser_toolset_20260801`). They automatically scan what the browser returns, such as page text or screenshots, and flag potential injections, meaning instructions planted in page content. After a flag, they steer the model to check whether the instruction really came from the developer before acting on it. They supplement the training Anthropic has given the tool's supported models, such as `claude-opus-5-5`, to resist these attacks.